**How environment variables shape a Terraform run against the Claude API**

Several `ANTHROPIC_` variables influence how the Anthropic Terraform provider (in beta) authenticates and where it connects. One is recommended, and the others need care.

*`ANTHROPIC_PROFILE`* selects a profile. In a pipeline it should select a Workload Identity Federation profile, the recommended credential there. A person at a terminal signs in with `ant auth login` instead. API keys come last, for cases where neither approach works, and neither keys nor tokens belong in the provider block, since a saved plan would contain them.

*`ANTHROPIC_FEDERATION_RULE_ID` and its companion federation variables* shouldn't stand in for that profile. A single `terraform apply` makes two connections. A profile keeps the access token so that the second connection can use it. The variables break wherever an identity token is accepted only once, and GitHub Actions is such a place by default.

*`ANTHROPIC_API_KEY` and `ANTHROPIC_AUTH_TOKEN`* take priority over all profiles once exported, and the provider gives no notice. Naming a profile inside the block removes that risk:

```hcl
provider "anthropic" {
  organization_id = var.organization_id
  profile         = "default"
}
```

*`ANTHROPIC_BASE_URL`* matters most with an organization-level login that holds the `org:admin` scope. When the variable names a proxy or gateway, the provider can send the admin token to that address. Starting each Terraform command with `env -u ANTHROPIC_BASE_URL` unsets it for that command:

```sh
env -u ANTHROPIC_BASE_URL terraform plan
env -u ANTHROPIC_BASE_URL terraform apply
```